*Autocomplete in my IDE shows `_id()` on a Claude `Message`. Internal stuff I shouldn't touch?*

It is there for you to call. In the Anthropic Java SDK, the method with a leading underscore gives you a response property's raw JSON value, wrapped in `com.anthropic.core.JsonField`:

```java
import com.anthropic.core.JsonField;

JsonField<String> id = client.messages().create(params)._id();
```

The naming follows the property: the `id` property has `_id()`. Once you hold the `JsonField`, you can ask `isMissing()` to learn whether the property was absent from the JSON response, ask `isNull()` to learn whether it was set to literal null, or read it with `asString()`.